After a deployment, a developer wants evidence that Claude API requests are still reading from the prompt cache. Reviewing the source code is the wrong test; the usage data returned on responses is what gives the answer. Suppose those numbers reveal fewer cache reads than before and the developer can find no cause. The feature that reveals what changed is called Cache Diagnostics.